**Memo to a new teammate: working with rubrics in Claude Managed Agents**

You will spend more time on rubrics than on any other part of our outcome code, so here is the background. In Claude Managed Agents (beta), a `user.define_outcome` event gives a session a task and a rubric. The rubric's reader is the grader, a separate evaluator whose context window is independent of the agent's. Once an iteration finishes, the grader scores it and tells the agent which criteria still have gaps, one criterion at a time.

Write the rubric in Markdown with that reader in mind. Every criterion should be explicit and gradeable by itself. "CSV has a numeric `price` column" works, and "data looks good" does not.

For a one-off job, inline text is simplest. This Python call targets an existing session and allows five iterations:

```python
client.beta.sessions.events.send(
    session_id=session.id,
    events=[{
        "type": "user.define_outcome",
        "description": "Build a DCF model for Costco in .xlsx",
        "rubric": {"type": "text", "content": RUBRIC_MD},
        "max_iterations": 5,
    }],
)
```

When many sessions need the same criteria, say valuation models for a dozen companies, call `client.files.upload(...)` once and swap the rubric line in each event:

```python
"rubric": {"type": "file", "file_id": rubric.id},
```

Whichever form you pick, the field must be present. If you seed a session through its `initial_events` array and the outcome has no `rubric`, the whole create request fails with a 400. The same 400 comes back when that array holds more than one `user.define_outcome`, so do not try to split a long rubric across two outcome events there.